**Zoom Meeting SDK, iOS. Join and start both fail with a vague error. What should I check?**

The "iOS Common Issues" guide in the Zoom plugin for Claude (in Anthropic's `knowledge-work-plugins` repository) lists three checks for a join or start call that fails with a generic error:

- **Signature:** validate its expiry and its role.
- **Meeting details:** confirm the mapping between the meeting number and the passcode.
- **Host flow:** confirm that it has a valid `ZAK`.

Note that the guide ties the `ZAK` check specifically to the host flow, so look at it when your app is acting as the meeting's host. The signature and meeting number/passcode checks are listed without that condition.